`voyageai.Client(api_key=api_key)` is how the Python `VectorDB` class in the Claude Cookbook's Contextual Retrieval guide (September 2024) builds the client that it uses to request embeddings from Voyage AI. The constructor's `api_key` parameter defaults to `None`; in that case the class reads the `VOYAGE_API_KEY` environment variable and passes its value to the client.

```python
class VectorDB:
    def __init__(self, name: str, api_key=None):
        if api_key is None:
            api_key = os.getenv("VOYAGE_API_KEY")
        self.client = voyageai.Client(api_key=api_key)
```